**Imported memories aren't guaranteed to carry over to Claude**

Pasting an export from another AI service into Claude and clicking "Add to memory" doesn't always result in those memories being incorporated. This holds whether the account uses the new memory experience or the older, legacy one. The limitation comes from the feature's status: Anthropic describes Claude's memory imports as experimental, with development still actively under way.